# Troubleshooting: adding a workspace to a Claude API telemetry destination

These entries cover the Claude API's Add a Telemetry Destination Workspace endpoint, `POST /v1/organizations/telemetry_destinations/{destination_id}/workspaces/{workspace_id}`. A telemetry destination is where workspace spans are sent, and the endpoint edits its workspace list.

**The request returns 400.** Check the destination's `workspaces.type`. A value of `all` means the destination keeps no workspace list, so the API answers an add request with 400. If you want that destination to cover a different set of workspaces, update its `workspaces` instead of calling this endpoint.

**One particular workspace can't be added.** Find out whether the workspace is archived. An archived workspace that is not yet on the destination's list cannot be placed on it.

**Spans stopped arriving after a successful call.** The destination's list is probably operating under `exclude`. In that mode, adding a workspace cuts off its spans from the destination. Only under `include` does adding a workspace start sending its spans there, so confirm the mode before adding.

**The call succeeded, but nothing changed.** The workspace may have been on the list before the request. Adding a listed workspace a second time has no effect, and the response is the entry that was already there. Its `created_at` field gives the time the workspace was added to the list, which helps to tell an existing entry from a new one.